**Q: I switched Claude for Outlook to "Skip all permissions" and it still asked me to approve something. I thought that mode turned every prompt off?**

It doesn't remove all of them. In the Claude for M365 add-ins, these tools can still ask in "Skip all permissions" mode:

- `execute_office_js`, the tool that runs a script Claude wrote, before a mailbox search you haven't yet allowed, or before a step the add-in treats as a security risk
- Outlook's `set_appointment_recurrence` and `update_writing_style`, before they write

If your organization sends telemetry to a custom OpenTelemetry collector (available for Claude Enterprise and direct-provider deployments), those calls are usually recorded with `tool.accept_decision` `auto_accept` in this mode. The value is set when the tool starts, so it doesn't show whether an approval card appeared during the run.